**Customer and agent compared in a Zoom Cobrowse SDK session**

The cobrowse-sdk skill in the Zoom plugin, a Claude plugin for planning, building and debugging Zoom integrations, outlines a typical Zoom Cobrowse SDK session with two roles: the customer and the agent. The roles are treated alike during setup and diverge once the session begins.

| Stage | Customer | Agent |
|---|---|---|
| SDK | Initialized on the customer page | Initialized on the agent page |
| JWT token | Role-specific | Role-specific |
| Entry into the session | Starts the session | Joins the session |
| PIN | Receives it | Uses it to join |

Setup is where the two sides match. The skill's flow opens with initializing the SDK on both pages and continues with generating JWT (JSON Web Token) tokens that are specific to each role.

The difference appears at entry. In the typical flow, starting the session belongs to the customer, who receives a PIN on doing so. Joining belongs to the agent, who uses the PIN that the customer received. The agent's step therefore depends on the customer's step having happened first.

The last item in the flow is described for the session and is not assigned to either role. The skill says that session events track three states: connected, disconnected and end.